For a monthly report, an operations analyst at a travel agency must count the agent memory that her team set up on Amazon Bedrock during March. Her current script downloads everything and throws away rows whose dates fall outside the month.

The beta List Memory Stores (Amazon Bedrock) endpoint of the Claude API can do that filtering itself. It lists memory stores, the named Managed Agents resources that attach to sessions, and takes two optional date-time query parameters. `created_at[gte]` returns only stores created at or after the given time, inclusive. `created_at[lte]` returns only stores created at or before the given time.

```http
GET /anthropic/v1/memory_stores?created_at[gte]=2026-03-01T00:00:00Z&created_at[lte]=2026-03-31T23:59:59Z
```

Both parameters look at creation time, not at when a store last changed. If the results span several pages, she must resend both dates with every request, since the `page` cursor doesn't carry filters.